**Q: Is there a worked example of using Claude to produce a spreadsheet, a slide deck and a written report in one run?**

Yes. The Claude Cookbook notebook "Claude Skills for financial applications", published October 15, 2025, builds an automated reporting pipeline in Python with the Anthropic SDK (2.0.0 or later). It chains three Anthropic-provided Skills, one for each file format, in this order:

1. Excel (`xlsx`) analyzes the data with calculations and charts.
2. PowerPoint (`pptx`) summarizes the insights in a presentation.
3. PDF (`pdf`) documents the process in a formal report.

The notebook sets its model to `claude-sonnet-5-5`, and the result is a reporting suite of three files on quarterly business metrics.